On the Claude API, programmatic tool calling (Claude invoking your tools from code in a code execution container) works through the Messages API with these models:

- Fable: Claude Fable 5.2, 5.1, and 5
- Mythos: Claude Mythos 5.2, 5.1, 5, and Mythos Preview
- Opus: Claude Opus 5.6, 5.5, 5, 4.8, 4.7, 4.6, and 4.5
- Sonnet: Claude Sonnet 5.6, 5.5, 5, and 4.6
- Haiku: Claude Haiku 5.5

Each request also needs the code execution tool at version `code_execution_20260120` or later.